A tools developer is building an internal admin screen that displays one trace export target for her organization's Claude API usage. She needs to know which keys to expect so that she can lay out the screen.

Her data comes from the beta endpoint Retrieve a Telemetry Destination, `GET /v1/organizations/telemetry_destinations/{destination_id}`, which describes an OpenTelemetry destination. The example 200 response has eleven top-level fields:

- `id`, `display_name`, and `type`, whose value is `"telemetry_destination"`
- the timestamps `created_at` and `updated_at`, such as `"2019-12-27T18:11:19.117Z"`
- `endpoint_url` and `header_names`, the latter an array of strings
- the nested objects `delivery_health`, `state`, `traces`, and `workspaces`

She puts `display_name` in the screen's title, renders `header_names` as a list, and gives each of the four nested objects its own panel.